An IT administrator prepares Linux workstations for new hires and wants a clear signal when someone's Claude Code login went through but the credentials weren't stored.

Claude Code hooks, which are shell commands run at lifecycle events, cover both outcomes through two matchers on the `Notification` event. `auth_success` fires when authentication completes. `auth_storage_failure` fires in place of `auth_success` when a claude.ai sign-in from a terminal session completes but Claude Code can't save the new credentials to its credential storage. The failure matcher requires Claude Code v2.1.288 or later.

Two entries in `~/.claude/settings.json` give each case its own message:

```json
{
  "hooks": {
    "Notification": [
      {
        "matcher": "auth_success",
        "hooks": [{ "type": "command", "command": "notify-send 'Claude Code' 'Signed in'" }]
      },
      {
        "matcher": "auth_storage_failure",
        "hooks": [{ "type": "command", "command": "notify-send 'Claude Code' 'Credentials not saved'" }]
      }
    ]
  }
}
```

The `notify-send` command needs a desktop notification daemon to display anything.